**Bucket limit and changing buckets under EFS**

Anthropic caps how many buckets can serve as customer-owned storage for Enterprise Frontier Safeguards (EFS, in beta on Claude Platform). Because of that limit, a conversation with the Anthropic account team comes ahead of replacing one bucket with another for organizations whose storage is in Google Cloud Storage. The same limit is why an organization on Amazon S3 contacts the account team when it wants to switch to a Google Cloud Storage bucket.